**Pointing Claude Desktop at Salesforce's current MCP server**

To stop Claude Desktop from using Salesforce's beta server, which is retired on March 8, 2027, the admin swaps the URL ending in `headless-360` for `https://api.salesforce.com/platform/mcp/v1/platform/headless` (a sandbox org has its own URL). **Client ID** takes the new Consumer Key, and **Name** is `salesforce`. The remaining current values are **Streamable HTTP** transport, **Bring your own client** OAuth, one authorization server such as `["https://login.salesforce.com"]`, and callback host `localhost`. In the Enterprise Admin Console, these fields belong to the entry under **Managed MCP servers** on the **Connectors** page of **Desktop 3P**.